**The smallest valid Create Workspace body**

A request body with a single field is enough to create a Workspace with the Claude API at `POST /v1/organizations/workspaces`. Data residency (`data_residency`), the Console color (`display_color`), a customer-managed encryption key (`external_key_id`), labels (`tags`) and an attached user profile (`user_profile_id`) can all be left out. The one field that must be present is the Workspace's name, a string between 1 and 255 characters long, so an empty string is too short. That mandatory parameter is `name`.

```json
{"name": "Research"}
```